Claude Code integrates with existing development workflows through terminal integration, according to the FAQ in Anthropic's article "What are the key benefits of transitioning to agentic coding for software development?" Anthropic says developers can incorporate it into their current practices gradually. The suggested path starts with specific tasks like testing or documentation and expands afterward to complete feature development.